**`forceLoginOrgUUID` on macOS with multiple organizations**

`forceLoginOrgUUID` restricts Claude Desktop logins to the organizations it names. On macOS, a Team or Enterprise plan administrator sets it in the configuration profile for the `com.anthropic.claudefordesktop` domain. For more than one organization, the key is a string that contains the JSON array of UUIDs:

```xml
<key>forceLoginOrgUUID</key>
<string>["<uuid-1>","<uuid-2>"]</string>
```

Claude Desktop picks the value up at launch, so the app has to be quit and reopened after the profile changes.